Anthropic needs a way to contact a developer about a plugin submitted to its directory, so the submission includes a contact email that the developer should confirm is reachable. Alongside the address are four acknowledgements, and every one of them has to be selected. The developer portal on claude.ai groups the email check and the acknowledgements on the step named **Compliance**.